**Q: New to this. How can I tell in how many chats versus Claude Code sessions a skill got used?**

The Claude API's Get Skill Usage endpoint (`GET /v1/organizations/analytics/skills`), open to Claude Enterprise organizations with a `read:analytics` key, gives each product its own object on the skill's row:

- `chat_metrics.distinct_conversation_skill_used_count`: distinct claude.ai conversations in which the skill was used
- `claude_code_metrics.distinct_session_skill_used_count`: distinct Claude Code sessions
- `cowork_metrics.distinct_session_skill_used_count`: distinct Cowork sessions

Note that the chat field counts conversations while the other two count sessions, so the names differ. When you request a date range with `starting_date` rather than a single `date`, these counts are approximate, with a typical error under 2%. They come back null on aggregated rows where a distinct count cannot be computed.